Acquiring information by improper means, or disclosing or using it in breach of a duty to maintain secrecy, is the third element in an IP template from Anthropic's claude-for-legal repository. Two come first: the information is not generally known and draws economic value from that fact, and its owner took reasonable measures to keep it secret. Citing 18 U.S.C. § 1836 and UTSA § 1, the claim-chart skill presents these as the baseline, to confirm before mapping, for trade secret misappropriation under the DTSA or UTSA.